Supported formats for C2PA Content Credentials (signed metadata manifests) on files from the Claude API's code execution tool include PNG, JPEG, GIF, WebP, TIFF, HEIC, AVIF, SVG, MP4, MOV, MP3, WAV, FLAC, and M4A. Text files, PDFs, and office documents go unsigned, as signing doesn't support those formats. Files that you upload are handled differently from generated ones: they are stored as-is, and any Content Credentials already in them remain.